Tom tests software for a ticketing company. The test suite for a rewritten module is all green, but an AI picked the cases, and he wonders whether the tests could fail at all.

In the Code Modernization plugin for Claude Code, `modernize-verify` addresses both doubts. It invents at least ten new inputs: boundaries, empty, huge and unusual order, plus malformed records when the user asked for exact behavior, quirks included. It then compares old and new output again, which catches a suite that passes only on the cases the model chose.

It also checks the checks. A deliberate one-line break, called the canary, must turn tests red. The comparison itself is tested by changing one byte of an output. Tom should note the condition on malformed records: they depend on having asked for exact behavior.